**When `ref` is `null` in a marketplace validation report**

`ref`, in the report that the Claude Enterprise Plugins API returns for a marketplace validation, names the branch that was read. It is `null` in three cases: the request named no branch and the default branch was read, the request gave a commit SHA, or the input was an uploaded archive. The companion field `commit_sha` identifies the validated commit. For an archive downloaded from a Git host, it is taken from the ZIP file's comment field, if the host recorded a commit there, and is not verified.